**Q: I blocked a tool under Organization plugin settings in one policy, and a user in that group isn't blocked. Doesn't a block always win?**

It doesn't. In the Enterprise Admin Console for Claude Desktop 3P, **Organization plugin settings** are tool permissions, and they normally come from the user's highest-ranked permission policy that sets them, or else from the organization-wide settings. The exception is a user who gets plugin marketplaces from several policies: the permissions in all of that user's policies then apply. Even so, when several policies set permissions for the same server, only the highest-ranked one applies to that server. A block that a lower-ranked policy sets on one of that server's tools has no effect, so set the block in the higher-ranked policy.